Asking for all of October 2025, a developer at a toy-repair service's help desk gets exactly seven days of Claude usage back. The call went to the legacy Admin API report `GET /v1/organizations/usage_report/messages` with daily buckets and no `limit`.

On this report and on the legacy `GET /v1/organizations/cost_report`, which is daily, `limit` counts time buckets. The defaults are 7 for `1d`, 24 for `1h` and 60 for `1m`, and the ceilings are 31, 168 and 1,440. Setting `limit=31` fits October's daily buckets, though the safe pattern is to follow `next_page` for as long as `has_more` is true.

Fetching consecutive pages can be done quickly. Polling is different: a job that repeats the same report should run about once a minute. The beta Usage and Cost Analytics API differs here, since its `limit` counts rows.